**Decision guide: build it yourself, or use what the Claude Platform added on June 9, 2026?**

Three pieces of plumbing that teams often write by hand received a platform counterpart on that date.

**Starting an agent at fixed times.** If the agent runs on Claude Managed Agents and the trigger is the clock, use scheduled deployments. They launched on June 9, 2026 and start sessions on a cron schedule, which removes the need to manage a scheduler. An agent that reviews open tickets every Monday morning fits this feature.

**Handing a secret to a program in the sandbox.** Check how the program authenticates. If a CLI, an SDK, or another service reads its key from an environment variable, use an environment variable credential in a Managed Agents vault. Vaults gained this credential type on June 9, 2026, and it securely injects the secret into the agent's sandbox. On June 30, 2026, these credentials also gained an `injection_location` setting, which controls whether the value is substituted at egress into outbound request headers, the request body, or both.

**Calling Claude from an Apple app.** If the app is written in Swift against Apple's Foundation Models framework, consider Anthropic's Swift package. It adds Claude as a `LanguageModel`, and calls go through `LanguageModelSession`, the same API that serves Apple's on-device model. Weigh three conditions before adopting it:

- The package was released in beta.
- Claude is a server-side model in this arrangement.
- The platforms listed at release were iOS 27, macOS 27, visionOS 27, and watchOS 27 (beta).